A Claude Max, Ultra, or Team plan gives its subscriber a second way onto the Claude API. Each of these plans includes monthly API credits, and claiming them is an alternative to buying credits on the Claude Console's Billing page, where the minimum purchase is $5 USD. Either action is enough to get started, which matters because new accounts include no free credits.